An engineer reading through the Claude for Manufacturing plugin notices that the plant's settings show up in several places: a web page, a summary, a report. He needs to know which one is the real configuration and how the other skills find it.

The authoritative copy is the memory block that the `onboarding` skill writes under this heading:

```
## Plant context
```

Every skill in the plugin reads that block by heading match, meaning it locates the configuration by that heading. The block's schema is in the skill's `reference/config-profile.md` file, which also fixes the format and field names. The config profile page he saw is only a rendering of the block. The skill tells Claude to show the full draft of the block first and to write it only in a later turn, after an explicit yes.